Rebecca supports analysts at a consulting firm on a third-party (3P) deployment of Claude Desktop. They kept asking why model names and descriptions in their picker differed from what friends saw on first-party Claude, so she maintained a comparison sheet by hand.

Model catalog support, added for 3P deployments in Claude Desktop v2.110.0 (2026-09-15), closed that gap. Model names, descriptions, and thinking or effort options in the model picker began following Anthropic's published Claude Code model catalog, matching what first-party users see. Rebecca's configured model list and its order stay unchanged. By default the app fetches the signed catalog from `downloads.claude.ai`, the host it already uses for workspace and Claude Code downloads, every 5 to 15 minutes. When that host cannot be reached, the app keeps the last catalog it fetched or the copy bundled with the app.